A Claude Code user who wonders what is taking up space in the session can view what has been loaded into context at that moment by running `/context`. A different question, which models the account can use and how to move to another one, is answered by `/model`. Since model names, versions and availability change over time, the list that `/model` displays is the authority for that account.